**I read "24 connections" somewhere about self-hosted Claude Managed Agents and Postgres. Is that a fixed number?**

It's a default, and it's an upper limit for one server's connection pool. The setting is `store.pool_max_conns` (`CMA_STORE__POOL_MAX_CONNS`), the most database connections that a single server's pool opens. Since the limit is per server, two servers at the default could open up to 48 pool connections between them.

You can change the value, as long as it's at least `4`:

```yaml
store:
  backend: postgres
  pool_max_conns: 12
```

Write it as plain digits, without a sign, leading zero, or underscore. The setting applies only when `store.backend` is `postgres`.